Priya's server gives an AI assistant the status of freight shipments. Behind the scenes it downloads each record from a carrier's web service, using a connection that only the server has. Because the data travels over the internet, she labelled every record with its web address, although the connecting application cannot open those addresses.

The Model Context Protocol (MCP) specification, version 2026-07-28, advises a different label. Each MCP resource, meaning data that a server shares with clients, is identified by a URI, and `https://` is meant for resources that the client can fetch and load directly from the web on its own. In other cases the server SHOULD prefer another URI scheme or define a custom one. This holds even when the server itself downloads the contents over the internet.

Priya switches to a custom scheme that follows RFC 3986:

```json
{
  "uri": "shipments://orders/1042",
  "name": "Shipment 1042"
}
```